Irrigation test finished, valves closed, and yet the greenhouse assistant never reports the outcome. The developer's function ran and returned a string, but that string stayed inside the local program.

In Claude Managed Agents (beta, header `managed-agents-2026-04-01`), a client hands a custom tool's output back by sending the session a `user.custom_tool_result` event. The event names the call it answers through `custom_tool_use_id`, whose value is the `id` of the `agent.custom_tool_use` event that announced the call. In the Python SDK:

```python
def send_result(call_id: str, text: str, is_error: bool) -> None:
    client.beta.sessions.events.send(
        session_id,
        events=[
            {
                "type": "user.custom_tool_result",
                "custom_tool_use_id": call_id,
                "content": [{"type": "text", "text": text}],
                "is_error": is_error,
            },
        ],
    )
```

The output travels as a text block in `content`, and `is_error` is `False` for a successful run. A call stays open until it has a result.